**What the MCP Inspector sends once DPoP is on**

Rafael maintains an authorization server and wants to know what traffic to expect from a client that proves possession of a key. He also has an older server that knows nothing about such proofs and fears it will break.

With DPoP (sender-constrained tokens, an experimental MCP extension that is off by default) enabled for a server, the MCP Inspector generates one ES256 key for that server and signs a DPoP proof on every token request. The authorization server's reply decides the rest:

- If it answers with `token_type: DPoP`, the Inspector presents the token under the `DPoP` scheme, with a fresh proof on every request to the MCP server. A `use_dpop_nonce` challenge is answered once.
- If it ignores the proof and returns Bearer tokens, it is unaffected.

Rafael's older server falls into the second case.